If the **HIPAA compliance** card is hidden in the Claude Console, one possible cause is that your company confirmed the organization doesn't process protected health information (PHI). That confirmation is made to obtain Enterprise Frontier Safeguards (EFS), and Anthropic keeps it on record. Such an organization cannot turn on HIPAA readiness, whether through self-serve enablement or through a negotiated Business Associate Agreement. Run workloads that process PHI in a different organization.